To know whether Claude can translate a particular language in a face-to-face conversation, check the languages that voice mode supports, because the two lists are identical. The language set for voice mode is also the one initially filled in as the user's own on the two-language card that appears before a session, and a tap on it changes the selection. Both behaviors belong to live translation, a beta in Claude for Android and Claude for iOS (iPhone only) for Pro, Max, and Ultra plans.